Marisol runs a small business that mails monthly boxes of specialty tea, and her online shop is built on Subbly, the ecommerce platform. She already uses Claude for writing and wonders whether it could also handle the shop itself, from customer lookups to a redesigned storefront.

The Claude marketplace lists a plugin for this called Subbly Ecommerce Toolkit. It connects an AI assistant to Subbly. Its listing names two kinds of work. The first is managing a store's products, bundles, subscriptions, customers, orders, coupons and webhooks. The second is building custom storefronts with the Subbly SDK and cart widget. Marisol's tea boxes are subscriptions and her redesign is a custom storefront, so both of her goals fall within that range. She adds the plugin with the "Add to Claude" link on its marketplace page.